**`frontend-design` skill**

`frontend-design` is the third example skill in Anthropic's November 19, 2025 article "How to create Skills." It guides the creation of distinctive, production-grade frontend interfaces that avoid generic "AI slop" aesthetics. Its description, the field that determines when a skill activates, says: "Use this skill when the user asks to build web components, pages, or applications." The instructions tell Claude to implement real working code with exceptional attention to aesthetic details and creative choices.